The `claude agents` command, which opens Claude Code's agent view (a research-preview screen for dispatching and managing background sessions), gained nine flags in v2.1.142:

- `--permission-mode`
- `--model`
- `--effort`
- `--dangerously-skip-permissions`
- `--settings`
- `--add-dir`
- `--plugin-dir`
- `--mcp-config`
- `--strict-mcp-config`

One of them changed in v2.1.210, when `claude agents --effort` began accepting `ultracode` instead of silently dropping it. These flags were not part of the first agent view release, v2.1.139.